Like `anthropic.messages.create`, the method `anthropic.messages.stream` in the Anthropic Ruby SDK is called with `max_tokens`, `messages` and `model`. The difference is delivery: the Claude API response is streamed over Server-Sent Events (SSE). Calling `each` on the returned object loops over what is streamed, and this example prints the `type` of each item.

```ruby
anthropic = Anthropic::Client.new
stream = anthropic.messages.stream(
  max_tokens: 1024,
  messages: [{role: "user", content: "Hello, Claude"}],
  model: Anthropic::Model::CLAUDE_OPUS_5_6
)

stream.each { |message| puts(message.type) }
```